Composition is the ability of several Agent Skills, specified together in one Claude Messages API request, to work jointly on a complex workflow. The Skills are listed in the `skills` array of the `container` parameter and may be pre-built by Anthropic, custom, or a mix. A single request can hold at most 20 Skills. Staying well under that cap is sensible when some would go unused, because including unused Skills impacts performance.